After a merger, Hana's company has staff on a second company email domain, plus a contractor on Gmail and an intern with a university .edu address. As a Claude Console Admin, she wants them all to find the organization when they sign up.

Organization discovery, which lets people find and join a Console organization with a business email address, works from a list of allowed domains. Hana goes to the Security page, clicks "Add domain" under Domains, adds the second company domain, verifies it, and toggles Discoverable on.

The contractor and the intern can't be covered this way, because personal email domains like Gmail and .edu domains can't be added to the list. She can send them email invitations instead. Discovery also isn't available if the organization has single sign-on (SSO) enabled.